**Q: I assumed `draft-offer` in Anthropic's HR plugin was only for producing the letter's wording. Is that all it's for?**

No, writing the letter text is one of four situations it is meant for. The description of the `draft-offer` skill, part of the `human-resources` plugin in Anthropic's `anthropics/knowledge-work-plugins` repository, says to use it when a candidate is ready for an offer, when assembling a total compensation package (base, equity, signing bonus), when writing the offer letter text itself, or when preparing negotiation guidance for the hiring manager. So someone still putting together the pay package, or a recruiter briefing a manager ahead of a negotiation, is also using the skill as intended.